**An eval set with should-flag and should-not-flag cases**

Take a Claude-powered ticket triager whose eval includes tickets that ought to be marked urgent and tickets that ought to be left alone. The first group are positives and the second are negatives. With both present, reporting only accuracy, the overall share of correct results, falls short of the recommended practice. Such a set calls for three figures: precision, recall and specificity, together known as the confusion-matrix metrics.